**Reading the content of flagged messages**

*Which permission lets someone see the actual prompt and response of a flagged message? We're on Claude Models on Google Cloud (Anthropic managed), and I figured the permission for getting a case would do it.*

The one you want is `complianceReviewItems.get`, a compliance permission for the Safety Cases API. It authorizes reading the prompts and responses of flagged messages through this route:

```
GET /v1/compliance/review/items/{id}
```

`complianceReviewCases.get` is a separate permission, tied to `GET /v1/compliance/review/cases/{id}`. Out of the three predefined IAM roles, only `roles/claude.admin` includes `complianceReviewItems.get`. Although it is a read-only `get` permission, `roles/claude.viewer` doesn't carry it, and neither does `roles/claude.user`.